`response.content`, on the object returned by `client.messages.create` in the Anthropic Python SDK, holds a list of content block objects. A content block is one typed piece of a Claude API reply, and the kinds include `TextBlock`, `ThinkingBlock`, `ToolUseBlock` and others. Because the list can hold different kinds, inspect a block's `.type` before reading its `.text`.

```python
for block in response.content:
    if block.type == "text":
        print(block.text)
```